**What's the new identifier for computer use on Claude Fable 5.2? I grepped our repo and found `computer_20251124` in three services, and someone said it has a successor.**

The successor is `computer_toolset_20260801`, the computer use toolset. Wherever a service declares the earlier `computer_20251124` tool and is moving to `claude-fable-5-2`, declare `computer_toolset_20260801` in its place.

Check where each of your three services sends its requests before editing. The replacement is needed on every platform other than Amazon Bedrock, including the Claude API, Claude Platform on AWS, Google Cloud and Microsoft Foundry. On those platforms, Claude Fable 5.2 answers a request that still carries `computer_20251124` with a 400 error. A service that calls the model through Amazon Bedrock is the exception and isn't required to make the switch.